**Command chaining compared with the pipeline pattern**

Two ways of composing Claude Code slash commands appear side by side in advanced-workflows.md, a reference in the command-development skill of the plugin-dev plugin, found in Anthropic's claude-plugins-official repository. Both examples involve `/test-all`, which makes the difference easy to see.

| | Command chaining | Pipeline pattern |
|---|---|---|
| Idea | Commands designed to work together | A command that processes output from previous commands |
| Example | "Prepare for code review" | "Analyze test failures" |
| Role of `/test-all` | Third step in the sequence | Should be run first if it hasn't been |
| Ending | Compiles results into review materials | Offers the user three follow-up actions |

In chaining, the individual commands are kept simple and single-purpose: `/format-code` just formats, `/lint-code` just lints, and `/test-all` just tests. A composition command orchestrates them. The example describes itself as a meta-command and lists its sequence as `/format-code`, `/lint-code`, `/test-all`, `/coverage-report` and `/review-summary`.

The pipeline example starts from output that already exists:

```markdown
## Step 1: Get test results
(Run /test-all first if not done)

Reading test output...
```

Having read the test output, it sorts failures into flaky tests (random failures), consistent failures, and new versus existing failures. It ranks them by impact (critical path vs edge case), frequency (always fails vs sometimes), and effort (quick fix vs major work). For each failure it produces a root cause hypothesis, a suggested fix approach, and an estimated effort. Finally it offers to fix the highest-priority failure, generate detailed fix plans for all of them, or create GitHub issues for each.